The consistency proof response for the Access Transparency transparency log (beta) contains the latest checkpoint along with the proof, so every run after the first requests it from the saved tree size. Only the first run uses the checkpoint endpoint. The new tree size then decides the append-only test:

| New size versus saved size | Result |
| --- | --- |
| Smaller | Fail |
| Equal | Root hashes must match |
| Larger | The RFC 9162 consistency proof must verify from the saved size and root hash to the new size and root hash |